**Finding the setting that controls who can call on Claude in Slack**

Marcus, the IT lead at a logistics firm, had been posting reminders in Slack asking warehouse staff not to mention Claude. The reminders were ignored, and he went looking for a real switch.

The control belongs to Claude Tag, which runs Claude in Slack, and an Owner of the Claude organization sets it. Marcus is an Owner, so he follows this path:

1. Under **Claude's access**, go to the **Channels** tab.
2. Select the **Slack** row, which opens the **Slack** page.
3. Switch to the **Advanced** tab.

There he can narrow the default, under which anyone in the connected workspace can invoke Claude in channels. Team plans show **Restrict to your organization**, which applies outside Slack Connect channels. Enterprise plans show **Restrict to roles with Claude Tag access**.